**Keep-alive pings in Claude Code on Amazon Bedrock**

Keep-alive pings figured in two Amazon Bedrock changes in the January 5, 2027 release of Claude Code, version 2.1.359. First, `ping` events began appearing for anyone using `--include-partial-messages`, and they can be ignored without harm. Second, ending a reply at the 5-minute mark while it still receives pings came to need `CLAUDE_ENABLE_BYTE_WATCHDOG` set to 0 alongside the idle timeout, `CLAUDE_STREAM_IDLE_TIMEOUT_MS`:

```
CLAUDE_ENABLE_BYTE_WATCHDOG=0
CLAUDE_STREAM_IDLE_TIMEOUT_MS=300000
```